**Q: We only want company-approved mods running in Claude Code. Is there a switch for that, and what does it actually block?**

Turn on `allowManagedModsOnly`, an option of the built-in `sec-default` plugin. Only the mods your organization deploys through managed settings, and those built into Claude Code, then load. A mod is a plugin whose behaviour lives in a hooks module. A hooks module that a person installed, named with `--plugin-dir` or keeps in their mods folder stays out whenever it loads or reloads. One already running when you set the option keeps running until then.

Settings hooks, status lines and `/goal` are not touched. `claude plugin test` is not covered either, because it runs a mod's tests in an engine of their own and loads nothing into a session.